**Registering a Claude Code self-hosted runner under a name other than the hostname**

By default, a Claude Code self-hosted runner registers with the hostname as its label. Release 2.1.248 gave operators two ways to replace that default with a label of their own. One is to set the `SELF_HOSTED_RUNNER_CLIENT_LABEL` environment variable. The other is to pass the label on the command line with the `--client-label` option:

```bash
claude self-hosted-runner --client-label <label>
```